An orchard-management startup notices that Claude Code brings current Anthropic SDK guidance to some files and not others. It appears for the TypeScript pest-advice bot but not for the harvest-prediction notebook, the CSS cleanup, or an old script that imports the OpenAI SDK.

This matches how the `claude-api` skill, bundled with Claude Code, activates. It has three automatic triggers:

* The code imports `anthropic` (Python) or `@anthropic-ai/sdk` (TypeScript/JavaScript).
* The developer asks to build, debug, or optimize something with the Claude API, an Anthropic SDK, or Managed Agents (beta).
* The developer adds, modifies, or tunes a model reference or a Claude feature in a file: prompt caching, adaptive thinking, compaction, tool use, batch, files, citations, or memory.

The skill does not activate for ML/data-science work, general programming tasks, or code importing other AI SDKs. Those exclusions account for the notebook, the CSS, and the script.